In Anthropic's `k12-check-for-understanding` skill, Step 1 is named Clarify and allows at most one question, asked only when the answer changes the items. Two questions qualify. One is the grade, when it isn't stated or inferable. The other is which standard, when the topic maps to two plausible ones. Everything else defaults silently, and the skill tells Claude never to ask about item count, format or rigor.